Omar, a DevOps engineer, runs agents in throwaway containers and already saves build artifacts between stages. He would like to carry a conversation forward the same way.

With the Claude Agent SDK he can move the session file. He persists this file from the first run:

```
~/.claude/projects/<encoded-cwd>/<session-id>.jsonl
```

Here `<encoded-cwd>` is the absolute working directory with every non-alphanumeric character replaced by `-`; a converted name over 200 characters is truncated and gets a hash appended. On the new host, Omar restores the file inside any directory under `~/.claude/projects/`, and only then calls `resume` with the session ID.

Any directory works because Claude Code searches beyond the current project directory for the ID. Before v2.1.223, the lookup covered only the current project directory and its git worktrees, and SDK versions that bundle an older CLI still behave that way, so Omar checks his bundled version.